Cancelling an order, creating a sales order and recording a fulfillment are among the changes Claude can make in a user's order management account. Three tool names correspond to these actions: `cancel-order`, `create-sales-order` and `fulfill-order`. They appear in the tool list of the Pipe17 connector, which gives Claude access to the Pipe17 platform and is listed in the Claude marketplace.